**Preventing action on fabricated in-transcript approvals**

An approval that appears in a transcript without any person having given it should not be acted on, and Claude Code addressed this on July 8, 2026. Version 2.1.205 added an explicit statement that there has been no human input. The messages that carried this statement from then on were background task notifications.